# The variance-commentary skill: purpose, inputs and deliverables

Anthropic's GitHub repository anthropics/financial-services contains an agent plugin named month-end-closer, and one of that plugin's skills is variance-commentary. The skill writes flux commentary, meaning written explanations of why account lines moved. It covers every P&L (profit and loss) and balance-sheet line over threshold and makes two comparisons for each: the current period against the prior period, and the current period against budget. Its intended uses are the month-end close package and management reporting.

Three sets of figures go in: current-period actuals, prior-period actuals and budget, all for the same scope. From these the skill produces a commentary table, in which each line flagged for commentary is described with the following columns.

| Column | What it holds |
|---|---|
| Line | The account or caption |
| Current / Prior / Budget | The three values for that line |
| Δ vs prior and Δ vs budget | Each difference, as an amount and as a percentage |
| Driver | One sentence explaining the movement from underlying activity |

The symbol Δ stands for the difference between two values. The columns follow the inputs closely, since the three input figures appear side by side and the two Δ columns measure the current figure against each of the other two.

The table is one of two parts of the output. It comes with a short narrative of 3–5 sentences that summarizes the period's biggest movers. The repository's README says that its agents draft analyst work product for review by a qualified professional and that every output is staged for human sign-off.